A pathology lab head isn't short of paper search tools. Her needs are elsewhere: sharing data with collaborators, drawing figures, applying AI to tissue work, and managing the lab's own data. She asks whether Anthropic's Bio-Research plugin reaches those areas.

It includes an MCP server (one of the plugin's data sources and tools) for each, labeled by a category placeholder:

| Provider | Purpose | Placeholder |
|---|---|---|
| Sage Bionetworks | Collaborative research data management | `~~data repository` |
| BioRender | Scientific illustration creation | `~~scientific illustration` |
| Owkin | AI for biology, covering histopathology and drug discovery | `~~AI research` |
| Benchling | Lab data management platform | `~~lab platform` |

These four are among the plugin's 11 MCP server integrations. If a placeholder is unfamiliar, or she needs to check which tools are connected, the plugin's CONNECTORS.md file is the place to look.